**NetSuite listing in the Claude marketplace**

NetSuite is a listing in the Claude marketplace, found at claude.com/marketplace/plugins/oracle-netsuite. Its tagline reads "Connect Claude to NetSuite data for analysis & insights." The listing's own description calls it "a flexible and scalable way to connect Claude to NetSuite and use AI to query and analyze NetSuite data." The page carries an "Add to Claude" link and a list of the tools it provides.